The `vendor-ai-review` skill in Anthropic's claude-for-legal repository tells Claude to run a flow-down test, which checks whether a vendor's commitments also bind the providers beneath it. The test applies to each flagged stacked-vendor term, especially training-on-data, data retention, subprocessor changes and liability, and has four steps:

1. Search the contract for flow-down language.
2. If it is present, quote and verify it.
3. If it is absent, produce a specific redline requiring it.
4. Flag the gap with a severity.

The skill rejects merely flagging "check upstream terms."